**Domain format in `allowed_domains` and `blocked_domains`**

`allowed_domains` and `blocked_domains` on the `web_search` and `web_fetch` tools of Claude Managed Agents (beta header `managed-agents-2026-04-01`) take plain hostnames. Each one must be a registrable domain name, such as `example.co.uk`, or a subdomain of one, such as `docs.example.com`. The permitted characters are ASCII letters, digits, hyphens, underscores and dots. A single trailing `/` is ignored. Because non-ASCII characters are not accepted, an internationalized domain name goes in its `xn--` (Punycode) form.